Sheet music is full of fine marks, and a developer building a practice app for pianists wants Claude to see scanned scores in as much detail as possible. She has spent an afternoon hunting for a header or setting that would unlock sharper image input on Claude Opus 5.6.

There is nothing to switch on. Claude 4.7 and later models, Claude Opus 5.6 among them, sit in the high-resolution vision tier, and that tier applies automatically with no beta header and no client-side opt-in. It accepts images up to 2,576 px on the long edge and up to 4,784 visual tokens each, where a visual token is one 28×28-pixel patch. She sends an ordinary `image` content block and names the model as `claude-opus-5-6`.

A score scan that exceeds either limit is still downscaled to fit. All other models use the standard tier: 1,568 px and 1,568 tokens.